**Q: I kick off a long subagent job from the Python Agent SDK and my UI just sits there. Is there some message I can listen for to show that it's still alive?**

Yes, watch for `TaskProgressMessage`. The Python Agent SDK emits it periodically while a background task (work tracked outside the main turn) is running. It is a dataclass that subclasses `SystemMessage`.

Five fields are always there: `task_id`, `description` with the current status text, `usage` (a `TaskUsage`), `uuid`, and `session_id`. Two are optional and default to `None`: `tool_use_id`, and `last_tool_name`, which names the last tool the task used.

```python
if isinstance(message, TaskProgressMessage):
    print(message.task_id, message.description)
    if message.last_tool_name is not None:
        print("last tool:", message.last_tool_name)
```

Check `last_tool_name` for `None` before you display it.